A brewery-compliance-free tasting-notes writer has a rule in its back end: when the contact who set up billing stops logging in, send the brewery a "please reconnect" notice. That rule is unnecessary for an app that uses Linked billing, part of Claude Platform OAuth (beta), which bills an app's Claude requests to the customer's own Claude organization.

The connection belongs to the brewery's whole Claude organization, not to the person who approved the app, so it stays when that employee leaves. Management doesn't depend on the original approver either. Any member with the Admin or Billing role can open the Linked platforms page in the brewery's Claude Console, at https://platform.claude.com/keys/linked-platforms. There they can see what the app has cost this month, set its spend cap, or unlink it. The developer can drop the notice and point the brewery to that page.